**Q: What's the recommended recipe for wiring a trusted vendor's MCP server into a restricted environment, and is there a catch?**

In a `limited` Claude Managed Agents (beta) cloud environment, leave `allow_mcp_servers` (Java: `allowMcpServers`; PHP: `allowMCPServers`; C#: `AllowMcpServers`; Go: `AllowMCPServers`) off, which is its default. Then add the server's host to `allowed_hosts`, and do the same for each MCP server you operate or trust.

The catch is a side effect of listing the host. Managed Agents makes the MCP connection from Anthropic's servers, yet every entry in `allowed_hosts` is also open to code in the sandbox. Once the vendor's host is on the list, sandbox code can send requests to it too, including uploads.